To set the origin of the artifact preview iframe in Claude Desktop on 3P (third-party), an administrator uses `userContentRendererUrl`. Custom inference headers go in `inferenceCustomHeaders`, and the lifetime of a sign-in session goes in `inferenceSessionLifetimeSec`. The kind of credential is chosen with `inferenceCredentialKind`, while the inference provider itself is chosen with `inferenceProvider`. Each of these is a managed-configuration key in the Connection category, and each one works with Admin Console deployments as well.